When a system goes down at his company, Idris, an operations engineer, gathers responders on a call. The leadership team also holds briefings for staff. He wants a single internal Mac tool for both, with data on how the session is performing and steps to follow if something breaks. The Zoom plugin, a partner-built Claude plugin in the anthropics/knowledge-work-plugins repository on GitHub, lists a fitting case among its macOS Video SDK scenarios: internal operations and runbooks. A runbook is a written operating procedure. The scenario covers controlled sessions for incident response and executive communications, which are Idris's two uses. It also has detailed telemetry (collected operational measurements) and recovery procedures integrated. Idris can therefore scope the tool around controlled sessions and treat telemetry and recovery procedures as built-in parts of the app.